Prompt caching reads fall into three pricing tiers, each a percentage of the model's base input price:

- **2.5%:** Claude Fable 5.2, Claude Mythos 5.2, Claude Fable 5.1, Claude Mythos 5.1
- **5%:** Claude Opus 5.6, Claude Opus 5.5, Claude Sonnet 5.6, Claude Sonnet 5.5
- **10%:** the general rate, for models outside those two groups

On Claude Mythos 5.1, for instance, 2.5% of the $10 input price gives $0.25 per million tokens.